To tell Claude which bundled script does what and how to invoke it, the author of an Agent Skill on Claude Platform can write one compact entry per script. Checking for overlapping bounding boxes is paired with `python scripts/validate_boxes.py fields.json`. Extracting all form fields from a PDF is paired with `python scripts/analyze_form.py input.pdf > fields.json` and with an output format:

```json
{
  "field_name": {"type": "text", "x": 100, "y": 200},
  "signature": {"type": "sig", "x": 150, "y": 500}
}
```

Such entries, each holding a name, purpose and command, go under a heading called "Utility scripts".